**Resumable Messages: beta status and the model cutoff**

Resumable Messages let a single assistant turn span several requests, so a long response can pause and finish later. The feature is in beta, needs the beta header `resumption-2026-10-08`, and is offered on select models only. On the Claude API, the supported set is Claude Opus 4.8 plus Claude 5 and later models. Cloud platforms are a separate question, because a cloud platform might support fewer models than the Claude API does. Confirm the model against the list for the platform that will serve the requests.